`claude-sonnet-5-6` is the ID that selects Claude Sonnet 5.6 on Claude Platform. Among the current Claude models, it is described as the best combination of speed and intelligence, and its role is everyday tasks. Claude Sonnet 5.6 costs $2 per million input tokens and $10 per million output tokens, which is half of what Claude Opus 5.6 charges for each.